Double-reporting can arise when a contractor paid through PayPal or Stripe already gets a 1099-K from the platform and the business also issues a 1099-NEC. Accountants do not all handle this the same way, so the decision on whether a 1099-NEC is also needed goes to the accountant. That is the position of the tax-season-organizer skill in Anthropic's small-business plugin, whose gotchas file marks a blanket instruction to file 1099-NECs for all PayPal-paid contractors as a bad pattern and has Claude flag the overlap.